**Questions developers ask before routing tickets with Claude**

*Is there one correct model for ticket routing?*
No. The decision weighs three things against each other: cost, accuracy, and response time.

*Which model is a sensible starting point?*
Claude Haiku 5.5, whose model ID is `claude-haiku-5-5`. Among current models it is the fastest and the most cost-effective. With effort set to `low`, it handles simple requests that arrive in high volume, and classification is that kind of request. In the Python SDK the setting is passed to `client.messages.create` as `output_config={"effort": "low"}`.

*When is a bigger model worth considering?*
Three situations point toward the larger Claude Sonnet model: the classification depends on deep subject matter expertise, there is a large volume of intent categories (the labels that a ticket can receive), or choosing a label takes complex reasoning.

*Do I have to write the classification prompt from nothing?*
No. The Claude Cookbook includes a metaprompt recipe, which has Claude produce a first draft of the prompt for you.

*Can I see how Claude arrived at a label?*
You can see a summary of it. Add this setting to the request:

```
thinking: {"type": "adaptive", "display": "summarized"}
```

The summary then appears in the response's `thinking` blocks.

*I turned that on, and some responses have no `thinking` block. Is something broken?*
That result is expected. Claude can skip thinking when a ticket is simple, so those responses arrive without the block. Code that reads the summary should treat the block as optional.